Unit tests for a greeting-card text service rebuilt the expected run settings by hand, layering each run's tweaks over a saved copy of the agent's configuration. That reconstruction can be dropped. When Claude Managed Agents (beta) creates a session from an `agent_with_overrides` object, which changes agent settings for that session only, the response's `agent` is the resolved snapshot with the overrides already applied. This Python call switches the model to `claude-sonnet-5-6` and clears the system prompt:

```python
override_session = client.beta.sessions.create(
    agent={
        "type": "agent_with_overrides",
        "id": agent.id,
        "model": {"id": "claude-sonnet-5-6"},
        "system": None,
    },
    environment_id=environment.id,
)
print(f"Model: {override_session.agent.model.id}")
print(f"System: {override_session.agent.system}")
```

Here `agent.model.id` shows the overriding model and `agent.system` shows the cleared system prompt. A test can assert on those values directly, while `agent.id` and `agent.version` still name the base agent.